# Test plan: malformed tool results against the Messages API

**Scope.** These negative tests confirm that our client recognizes and repairs four 400 `invalid_request_error` responses from the Claude Messages API. The fixtures use async tools, where a custom tool's call gets a running result (`status: "running"`) and then late results. Run them outside batch processing with a model that supports async tools. Match on a substring, since most messages begin with the path of the offending block.

**T1. Silent failure.** Send a result with `status: "failed"` and no `content`, then repeat with empty `content` and with `is_error: true` in place of `status`.
*Expect:* ``content cannot be empty if `is_error` is true``.
*Repair:* state what failed in `content`.

**T2. Screenshot in a failure.** Send a failed result that has a text block and an image block.
*Expect:* ``all content must be type `text` if `is_error` is true``.
*Repair:* keep the text and remove the image.

**T3. Caption beside references.** Send a single final result with `tool_reference` blocks plus a text block. Repeat with an image and with a document.
*Expect:* `cannot be mixed with other content`.
*Repair:* delete everything except the `tool_reference` blocks.

**T4a. Corrupted ID.** Alter one character of a late result's `tool_use_id`.
*Expect:* ``unexpected `tool_use_id` found in `tool_result` blocks``, which signals a result that isn't a call's first and matches no async call in `messages`.
*Repair:* restore the correct ID.

**T4b. Ordering on a message thread.** With the call held in a message thread, put text ahead of the late result in the continue request's first message.
*Expect:* the same error as T4a.
*Repair:* move the late result in front of the text.